**How to run use-case-triage before configuring ai-governance-legal**

The use-case-triage skill belongs to the ai-governance-legal plugin in Anthropic's claude-for-legal repository. These steps cover a first run by someone whose practice profile, the plugin's `CLAUDE.md` configuration file, has not been filled in.

1. **Invoke the skill.** Type `/ai-governance-legal:use-case-triage` and describe the use case, or supply `batch` to triage a list. The skill is also meant for requests such as "triage this use case", "can we use AI for X", "is this approved" and "what do we need to do to use AI for X".

2. **Pick one of two paths.** When the profile still contains `[PLACEHOLDER]`, the skill has Claude offer a choice. You can run `/ai-governance-legal:cold-start-interview`, which the skill describes as taking 2 minutes, and then get triage tailored to your practice. You can instead say "provisional" to triage against generic defaults, with every output tagged `[PROVISIONAL — configure your profile for tailored output]`.

3. **Know what provisional mode assumes.** Its defaults are a middle risk appetite, a lawyer role, US jurisdiction and no registry. Since there is no registered entry to match, classification rests on general AI governance principles. The reviewer note and every finding block carry the tag `[PROVISIONAL]`, and the output closes by recommending the cold-start interview for results calibrated to your registry, jurisdiction and risk appetite.

4. **Expect no matter prompt by default.** Matter workspaces, which keep per-matter context and output folders, are disabled (`✗`) by default for in-house users, so the skill uses practice-level context. If workspaces are enabled and no matter is active, the skill has Claude ask which matter applies. Answer by running `/ai-governance-legal:matter-workspace switch <slug>` or by saying `practice-level`.